**Q: Is there still a good reason to assign the AI a role? And if I don't, how do I get an expert's angle?**

Role prompting, which sets an expert persona or perspective in the query, might help in three cases listed in Anthropic's article "Best practices for prompt engineering for 2026" (November 10, 2025). You may need consistent tone across many outputs, you may be building an application that requires a specific persona, or you may want domain expertise framing for complex topics.

As the modern alternative, the article says that being explicit about the perspective you want is often more effective than assigning a role. Where a role prompt would begin "You are a financial advisor," it suggests: "Analyze this investment portfolio, focusing on risk tolerance and long-term growth potential."